Ledger Reconciliation (`RECONCILIATION_LEDGER`) is where the tres-report-advisor skill, part of the TRES Finance plugin for Claude Code, starts for a month-end close. The report reconciles on-chain data against the books, and its Summary tab gives a one-glance pass/fail. If the user needs only quantity movement without the on-chain comparison, the skill says Asset Roll Forward is simpler. If cost basis movement is needed, Cost Basis Roll Forward is added.